Anthropic's article "Build responsive web layouts" (October 10, 2025) advises that improving an existing responsive layout should start with an audit of its breakpoints, the viewport widths at which styles change. They should align with content needs rather than generic device widths. Many layouts use the standard 768px and 1024px values, the article notes, but actually need adjustments at other widths where specific content wraps or overflows. For larger codebases it suggests asking Claude Code to "find rigid layouts and suggest flexible alternatives", after which the tool examines grid configurations, fixed-width containers and inflexible flexbox patterns across the project.